**Sending an Agent SDK session's API traffic through a gateway**

To make a Claude Agent SDK session reach the API by way of a gateway, give the Claude Code process that runs it the gateway's URL as an environment variable. That variable is `ANTHROPIC_BASE_URL`, and it goes in the `env` option. TypeScript's `env` replaces the whole subprocess environment, so spread `process.env` alongside it; Python merges and needs only the single entry. Adjusting API timeouts and stall detection works the same way, through variables that Claude Code reads from `env`.

```typescript
const options = {
  env: { ...process.env, ANTHROPIC_BASE_URL: "https://gateway.example.com" },
};
```

```python
options = ClaudeAgentOptions(
    env={"ANTHROPIC_BASE_URL": "https://gateway.example.com"},
)
```